"Manage your context" is one of the steps in Anthropic's virtual workshop "Claude Code, Level 1: From Ticket to Pull Request". It has two parts. Attendees look at what fills the context window while they work in Claude Code, and they choose the right model and the right effort for the work in front of them.